After a reorganization, the maintainer of a ski-resort booking assistant has logs of past Claude API responses and a long list of vaguely named keys. He wants to narrow down which keys are tied to the area where the booking traffic ran.

Two values on Claude Platform line up for this. The `anthropic-workspace-id` response header gives the ID of the workspace that a request's credential resolved to. In the Admin API, the `scope` field of a Developer API key carries the ID of the workspace that the key is scoped to, and this includes the default workspace. Keys whose `scope` holds the logged ID, such as `wrkspc_01JwQvzr7rXLA5AGx3HKfFUJ`, are scoped to that workspace.

Reading the Admin API takes a Console Admin API key, an access token with the `org:admin` scope, or a personal or service account key scoped to the organization. Keys scoped to a single workspace don't work there.